**What exactly sets off `vault_credential.refresh_failed`? Any auth problem on any credential?**

It is narrower than that. This Claude Managed Agents (beta) webhook event fires when an `mcp_oauth` credential in a vault cannot be refreshed. An `mcp_oauth` credential holds an OAuth token for an MCP server, and the platform refreshes its access token after expiry. The event has two triggers: the refresh token is invalid, or the OAuth server returned an irrecoverable error.

Subscribe to the webhook to be told when this happens. To learn which kind of failure you are dealing with, call `POST /v1/vaults/{vault_id}/credentials/{credential_id}/mcp_oauth_validate` and act on the `status` that comes back, which is `valid`, `invalid` or `unknown`.